**`--drain-wait-sec` and rolling restarts**

`--drain-wait-sec` sets how many seconds a Claude Code self-hosted runner waits for running turns to finish at the start of its drain, the graceful shutdown. Its default is `0`, so a restart cuts off any turn still running, and the session resumes on another runner without its unpushed work. To let turns finish before a rolling restart, set this flag and also raise the stop timeout, the time your supervisor allows after `SIGTERM` before killing the runner. Self-hosted environments remain in public beta on Team and Enterprise plans.